A toxicologist has measurements spread across several databases and storage buckets. She needs to work out which of them actually help forecast whether a compound will harm patients, and testing each correlation by hand is slow.

Axiom, which builds AI to predict drug toxicity, describes handling this with Claude agents and MCP servers, the connectors that give an agent access to outside systems. Axiom says that with the right MCP servers, Claude agents can directly query databases and storage services to interpret, transform and test correlations in data. They also help identify which data and features are most useful for predicting clinical drug toxicity. On the engineering side, Axiom says it has used billions of tokens in Claude Code, Anthropic's coding tool, and uses it to write many of its pull requests (PRs).